**`url` and `git`: marketplace source versus plugin source in Claude Code**

The type name `url` has two meanings. As a marketplace source, which locates a `marketplace.json`, it is a direct link to that file and takes `url`, `headers`, and `headersHelper` (the last requires Claude Code v2.1.238 or later). As a plugin source, which locates one plugin, it is a git repository to clone and takes `url`, `ref`, and `sha`. The type `git` is a repository to clone with `url`, `ref`, `path`, and `sparsePaths`, and it exists only as a marketplace source.